A regional sales director has been handed a new territory and needs a list of companies his team has never tracked. In Common Room, those companies are the `ProspectorCompany` object type, which covers companies not yet in Common Room. The Common Room plugin's prospect skill uses it for net-new lists, territory planning and top-of-funnel expansion.

The director can narrow the list by firmographic and technographic details: industry, size, geography, funding, revenue and tech stack. Those are the only filters and fields this type has. `ProspectorCompany` carries no signals, scores or activity, so he cannot rank these companies by score or recent engagement. Signal and score filters belong to the other type, `Organization`, which holds companies already in the workspace.